**Covering every ending in a response handler**

Ingrid is writing a typed client for her company's recipe app and wants her switch statement to cover every way a reply can finish. While streaming, she also noticed an empty value at the very start and suspected a bug.

The field she needs is `stop_reason` in a beta Claude Messages API response (POST `/v1/messages`), which gives the reason the response stopped. It has ten possible values: `end_turn`, `max_tokens`, `stop_sequence`, `tool_use`, `pause_turn`, `server_timeout`, `compaction`, `refusal`, `model_context_window_exceeded` and `schema_enforcement_failed`.

The empty value is expected. `stop_reason` is null only in the `message_start` event of a streaming response. Ingrid's type should therefore be the ten strings plus null, with the null case handled where she reads `message_start` and not treated as a failure.